A purchasing manager at a new site has live links to the business system and the maintenance system, but nobody has set up scheduled spreadsheets yet. She wants orders, stock and equipment records in one workbook.

With no files available, the data-consolidate skill in the Claude for Manufacturing plugin runs on the live connectors alone and counts that as a complete outcome. It tells Claude to ask for the date window, or take it from the plant context, then pull the ERP and any live CMMS (maintenance system) connector scoped to that window.

Claude emits the tabs those connectors can fill: parts, production work orders, sales orders, inventory, assets, purchase orders and maintenance work orders. It is also to state that every source in the run was connector-sourced, so the report's freshness banner shows the connector timestamps and not an export cadence.